New sessions keep appearing on schedule even though the person who set up the job lost Google Cloud access last week. That is expected behavior for Claude Managed Agents (beta) on Claude Models on Google Cloud (Anthropic managed): a scheduled deployment continues to run after its creator's access is revoked. Ending the cron triggers requires acting on the deployment directly. Pause suits a schedule that may be resumed later, while archive ends the schedule and leaves the deployment unmodifiable.